`--environment-key` is the flag that hands an environment key directly to `ant beta:worker poll`, the `ant` CLI worker for self-hosted Claude Managed Agents environments. When it is present, it overrides whatever `ANTHROPIC_ENVIRONMENT_KEY` contains. When it is absent, the command falls back to that variable. The same fallback applies to the environment ID, which is read from `ANTHROPIC_ENVIRONMENT_ID` if `--environment-id` is omitted.

```sh
ant beta:worker poll --environment-id env_... --environment-key sk-ant-oat01-... --workdir /workspace
```